A 400 error on a computer use request right after switching to Claude Sonnet 5.6 can point to an outdated tool version, since the model rejects every computer use tool version that came before the toolset. Remove the old tool and its beta header, revise the request, and rework the agent loop so that it copes with multiple actions arriving in a single turn. The replacement that Claude Sonnet 5.6 supports is the `computer_toolset_20260801` toolset.